**Notebook 00: Research Agent**

Notebook 00, titled Research Agent, opens the Claude Cookbook's three-part agent SDK tutorial series (as of September 12, 2025), which uses the Python package `claude_agent_sdk`. It covers three areas. The first is core SDK fundamentals, taught with `query()` and `ClaudeSDKClient`. The second is basic tool usage with the WebSearch and Read tools. The third is simple agent loops together with conversation management. Its complete implementation sits in the `research_agent/` directory.